**Q: Out of the box, does the litigation-legal plugin keep one client's files away from work on another client's matter? I believe it does, but I want to be sure.**

Your belief matches the default setting. The practice-level CLAUDE.md of Anthropic's litigation-legal plugin carries a `Cross-matter context:` flag, and it is `off` unless changed. The `matter-workspace` skill states the rule for that state plainly: a skill working in matter A never reads files in `matters/B/` for any other `B`. In the skill's words, this is "the confidentiality guarantee the setting exists to provide." With the flag off, a skill working in `acme-msa-2026`, for instance, is instructed never to open the `zenith-renewal` folder.